**Optional workspace condition versus the setup key policy**

The optional workspace condition is an addition to the key policy of an AWS KMS key that serves as an Anthropic customer-managed encryption key (CMEK). It names the workspaces that may use the key, and any workspace it omits is refused. Without it, the policy written during CMEK setup stays open across the organization: each workspace in the Anthropic organization can use the key. Workspaces are named in the condition by compartment ID, and each ID must be added before the key is attached to that workspace.